Command Prompt users on Windows add the Claude Code folder to PATH through System Settings: under Environment Variables, the User PATH variable needs the entry `%USERPROFILE%\.local\bin`. That edit is called for when the check below returns no output:

```batch
echo %PATH% | findstr /i "local\bin"
```

Once the entry is saved, restart the terminal and confirm the fix:

```batch
claude --version
```

A terminal inside an editor takes its PATH from the editor, so if `claude` is still not found there, the editor needs quitting and reopening as well.